Claude Code fast mode, the configuration that trades a higher per-token cost for quicker responses, is supported on three models on the Anthropic API: Fable 5.2, Opus 5.5 and Opus 5. For Opus 5 it is a research preview, while for Fable 5.2 and Opus 5.5 it is available without that label. Fast mode isn't generally available for Opus 5.6. On subscription plans, it bills to usage credits only.